Errors that end scripts in Claude Managed Agents (beta) sessions with async tools include these two. One is a `session.error` event that ends the turn because of a safety check by Anthropic. The other is an `exhausted` error, a `session.error` whose `retry_status` has the type `exhausted`, raised because the thread isn't allowed to run or to use its model. Neither counts as a stop. At both, the server closes the scripts' calls too. In a self-hosted sandbox, a worker can still run a closed call, so closing doesn't reliably prevent an action there.